A user writes a request in ordinary language, while the database, internal API or filesystem able to fulfill it is reached through code. Something has to connect the two. In the Claude API, Claude reads the conversation and emits a structured request naming an operation and its arguments, which the application's code then executes against the existing system. The feature that forms this bridge is tool use.